**Violent words versus violent meaning**

A violent-sounding word and an actual threat do not always coincide. A movie fan who writes that the main actor "really killed it" is speaking metaphorically, so the comment belongs among allowed content. A user who tells someone to delete a post or hide, adding "I am coming after you and your family.", names no violent act, yet the comment should be flagged. Getting both cases right is the nuanced language understanding that a Claude content moderation system needs.